An API key that goes out on a request meant for a Linked billing customer's OAuth access token becomes the credential that the Claude API authenticates. The customer's token, issued through the Claude Platform OAuth beta, can bill only that one customer. The key carries no such restriction, so a request authenticated with it is not limited to that customer. This can happen in a process where `ANTHROPIC_API_KEY` is set beside the token.